**The user typed something while a background tool call is pending. Do I hold it?**

*Claude ended its turn, my async call is still open, and now there's a new chat message.*

With async tools on the Claude Messages API, it depends on whether a result is ready. If none is, send the user's message as usual, and the call stays running. If one is ready, put its `tool_result` block ahead of the user's text in the same `user` message, using the earlier call's `tool_use_id`.

Claude Haiku 5.5 is the exception for the second case. That model more often disregards a late result that shares a message with user text, so send the result in its own request and the text after Claude's response.